# Briefing: Telemetry from the agents-md Mod in Claude Code

**Subject.** agents-md is a plugin built into Claude Code that treats `AGENTS.md` as project instructions according to its `instructionFiles` mode. A load of the plugin's module can produce three kinds of telemetry row.

**Content and route.** The rows hold counts and closed choices only. No path and no file text is recorded in them. Each one goes through `$.telemetry.log`, and `$.telemetry` is the noun supplied by the separate telemetry plugin. Where that plugin is not seated, the calls are dropped without a trace and nothing else about agents-md changes.

**`agents_md_mode`.** This row is sent once per fresh load, at `session.start`, with the properties `mode` and `is_interactive`. The `session.start` hook runs in every mode, lets the start pass straight through and never awaits the row, so the plugin does not hold up the session's start. On the first start of a load, the same hook logs how a value stored under the legacy `projectInstructions` key is read.

**`agents_md_load`.** The first context of a load sends this row under `claude-md-or-agents-md` and `claude-md-and-agents-md`. Its properties are:

- `mode`
- `file_count`, the `AGENTS.md` files handed to the engine
- `import_count`, their `@` imports
- `total_content_length`
- `yielded`, whether `claude-md-or-agents-md` stood down for a `CLAUDE.md` of the project's own
- `walk_failed`

One `$.telemetry.mark` for feature `agents_md` accompanies it. The mark is `ok`, or `sad` with reason `walk_failed`.

**`agents_md_nested`.** A `Read` that attached nested `AGENTS.md` files, meaning ones found in directories between the project root and the file being read, sends this row with `mode` and `file_count`.